**What else a computer use tool definition can hold**

Sorting the optional settings by value type shows what a single computer use tool accepts in Claude's beta Messages API. Booleans go in `defer_loading`, `strict` and `enable_zoom`. A number or null goes in `display_number`, and an array of maps goes in `input_examples`. The fields `allowed_callers` and `cache_control` complete the list. This set of optional fields belongs to the tool version `computer_20251124`, whose object is `BetaToolComputerUse20251124`.

```json
{
  "type": "computer_20251124",
  "name": "computer",
  "display_width_px": 1280,
  "display_height_px": 800,
  "display_number": null,
  "allowed_callers": ["direct"]
}
```